# Annotated transcript: what a Claude thinking agent's log shows and hides

Below is the second turn of an inventory agent built on the Claude API with the Python SDK. It calls `claude-opus-5-6` with adaptive thinking and `display` set to `"summarized"`, and it has one tool, `get_record`, which returns product and supplier records. In the first turn it fetched MUG-7 and SUP-2. The records are made up and the wording is illustrative.

```text
> How about MUG-9? Can both share one order?
[tool_use] MUG-9
[thinking] 300 units at 30 a week is 10 weeks. Both come from SUP-2, with a 200-unit minimum.
[text] MUG-9 has about 10 weeks of stock. Both come from SUP-2, so they can share an order.
```

**First output line.** The turn opens with a bare tool call. Under adaptive thinking a response may hold no thinking block, and this printer copes because it switches on each block's type:

```python
for block in response.content:
    match block.type:
        case "thinking" if block.thinking:
            print(f"[thinking] {block.thinking}")
        case "tool_use":
            print(f"[tool_use] {block.input['id']}")
        case "text":
            print(f"[text] {block.text}")
```

**A call that is absent.** No lookup of SUP-2 appears, yet the 200-unit minimum is cited. The supplier record from turn one is still in `messages`, so `claude-opus-5-6` works from it.

**The thinking line.** This text is a summary, and a summary does not reveal what the thinking cost. That figure comes from `usage`: total the output tokens and the thinking tokens over every request in the turn.

The transcript depends on three habits that any agent with thinking needs. It reads blocks by type, it returns each response to the API whole, and it only adds to the history.